A physical education teacher working through an AI course has scribbled her personal lines about AI on a sticky note and isn't sure where they are supposed to live. In the Claude Academy course AI Fluency for K-12 Educators, they have a designated home. The ethical commitments drafted in the lesson on ethics and responsible AI use are added to the educator's context document from The 4D Framework lesson of the same course. She opens that document and writes in her three commitments: the decisions she will not hand to AI, when AI is useful to her or her students, and what she will do when unsure whether a use is ethical. The course advises revisiting them as students, context and tools change.